# Design note: why MCP elicitation defaults are one optional field

In the Model Context Protocol (MCP), an elicitation is a request through which a tool asks for information on demand, using a schema that describes the fields a user fills in. Before SEP-1034, only `BooleanSchema` could carry a default value. SEP-1034, a Standards Track proposal created on 2025-07-22 that reached Final status, extended optional defaults to all primitive types by adding a `default` field to `StringSchema`, `NumberSchema` and `EnumSchema`.

The accepted change to the number type shows how small the design is:

```typescript
export interface NumberSchema {
  type: "number" | "integer";
  title?: string;
  description?: string;
  minimum?: number;
  maximum?: number;
  default?: number; // NEW
}
```

Three other designs were weighed and turned down.

**Server-side templates.** Servers could have kept form templates separately and used them to pre-fill values. SEP-1034 rejected this because it adds complexity.

**A new request type.** Forms with defaults could have had a request of their own, distinct from ordinary elicitation. The proposal rejected a second request type because it would fragment the API.

**Required defaults.** The `default` field could have been mandatory. That would have broken existing implementations, so the field is optional, as the `?` in `default?: number` indicates.

The chosen approach followed the precedent that `BooleanSchema` had already set with `default?: boolean`, instead of creating a new mechanism, and it kept client implementations simple.

SEP-1034 is preserved as a historical record of the design as accepted. Protocol changes made after finalization are not reflected in it, and the current MCP specification and its changelog hold the authoritative requirements.